How does a paint maker's prompt-review service know who is calling it? The developer's first idea is a hard-to-guess URL, since any stranger who found the address could post fake conversations to it.

Inference hooks, available to Claude Enterprise organizations, provide a real proof of origin. For each governed request, Anthropic sends an HTTPS `POST` to the endpoint that the organization has configured for its AI security server, the service that returns allow or deny verdicts. The request body carries the conversation transcript. Each request is signed according to the Standard Webhooks specification, and verifying that signature tells the server that the call came from Anthropic.

Signing begins only once the organization generates its signing secret. The developer should have the secret generated before relying on verification, because requests sent earlier than that do not carry the signature.